**Two jobs drawing on one request allowance**

Amara maintains two scheduled jobs at a university: one reads who has been given each member-owned Plugin, and another makes other Plugin lookups and validation calls. She planned each job as if it had its own allowance. They actually share one.

List Plugin Shares (`GET /v1/organizations/plugins/{plugin_id}/shares`) in the Claude Plugins API has a rate limit of 300 requests per minute. The limit belongs to the organization the key was created in, or to the parent organization if the key has no organization of its own. All Plugins API `GET` and validation requests count against the same 300.

Amara paces the two jobs so that their combined traffic stays within 300 per minute, and she sets `limit` to 100 to fetch more shares per request. The Plugins API is for Claude Enterprise organizations only.